A developer building a customer support dashboard wants Claude to look up tickets on a remote server that rejects every unauthenticated call. She has finished the server's OAuth sign-in and holds an access token, but she doesn't know where it belongs in her request.

The MCP connector, a beta feature of the Claude Messages API, links Claude to remote Model Context Protocol (MCP) servers without a separate MCP client. Each server has its own entry in `mcp_servers`, and the token goes in that entry's `authorization_token` field:

```json
{
  "mcp_servers": [
    {
      "type": "url",
      "url": "https://example-server.modelcontextprotocol.io/sse",
      "name": "authenticated-server",
      "authorization_token": "YOUR_ACCESS_TOKEN_HERE"
    }
  ]
}
```

Her request also needs a matching `mcp_toolset` entry in `tools`. She must complete the OAuth flow before calling the API, and her own code refreshes the token as needed.